**Recently active AND created this month, in one query?**

*I added `created_at.gte` to my activity-ordered request and got a 400.*

That combination isn't supported. Once `order_by=updated_at` is set on the Claude Enterprise Compliance API remote session list, the only filter allowed alongside `updated_at.*` is `organization_ids[]`. Adding a `created_at` range, `user_ids[]` or `project_ids[]` returns a 400. The reverse holds too: `updated_at.*` filters are rejected with a 400 unless the request uses `order_by=updated_at`.

Entries carry the same fields as in the default order, `created_at` included, so you can narrow the polled results in your own code. Activity-ordered requests also have a rate limit of their own, which matters when you choose a polling frequency.